**Once I start a /goal run in Claude Code, I assume it's a black box until it finishes. No progress information at all, right?**

That assumption is mistaken. The `/goal` command in Claude Code takes a completion condition, like all tests passing, and keeps Claude looping until it holds. While that loop is running, Claude Code displays an overlay with three figures: the elapsed time, the number of turns, and the tokens used. You can check the overlay during the run to see how long Claude has been working, how many turns it has gone through, and how many tokens it has consumed so far.